Whether a PagerDuty event triggers, acknowledges or resolves an alert is decided by one field of the Events API v2 `/v2/enqueue` body, `event_action`, set to `trigger`, `acknowledge` or `resolve`. The 32-hex-character integration key travels in the same body under the name `routing_key`. Both fields appear in the endpoint reference of the claude-tag-plugins `pagerduty-api` skill. A trigger event begins like this:

```json
"routing_key": "<32-hex-char integration key>",
"event_action": "trigger"
```